A rebalance rationale memo for the compliance file is the last output of a workflow that first measures how far a client's allocation has drifted from the investment policy statement (IPS) or model portfolio. Along the way it performs model-portfolio mapping and rebalance preparation, listing tax-aware rebalance opportunities for the advisor to consider. Its inputs are holdings and tax lots from the custodian (Schwab) and performance from whichever portfolio platform is connected: Orion Connect, Addepar or Envestnet/Tamarac. This workflow is `portfolio-rebalance-review`, a skill in the Claude for Financial Advisors plugin from Anthropic.